**The `betas` parameter and the beta namespace**

The `betas` parameter, which lists the beta headers for a single request, is not recognized on `client.messages.create()`. The CLAUDE.md of the Skills cookbook in anthropics/claude-cookbooks records this as a development gotcha and says that any request passing `betas=[...]` should go through `client.beta.messages.create()`.

```python
# ❌ Wrong
response = client.messages.create(container={...}, betas=[...])

# ✅ Correct
response = client.beta.messages.create(container={...}, betas=[...])
```

The arguments match in both calls, and only the namespace differs.